"When the bot generated incorrect but specific statements, people were frustrated," Tomas Reimers said of his company's first experiments with AI code review, in which models hallucinated and confidently claimed pull request problems that didn't exist. Those disappointing trials date to early 2023 and followed repeated requests from development teams. Reimers is a co-founder of Graphite, and his account appears in Anthropic's case study on the company.